An architecture practice has designers on Macs, accountants on Windows PCs, and a separate group whose Claude Desktop connects through Amazon Bedrock. Tobias, the IT manager, wants the company's threat-monitoring agent to watch the code that Claude Cowork runs on all of these machines, and he needs to know which groups are eligible before he plans anything.

The feature he needs is running an endpoint detection and response (EDR) sensor in Claude Cowork, which puts the sensor inside the isolated virtual machine where Cowork executes commands on a user's computer. It is available in beta for Team and Enterprise plans. It works on Claude Desktop for macOS and for Windows, which matches the designers' and accountants' platforms. It is also available for Claude Desktop connected to Amazon Bedrock, Google Cloud Vertex AI, or Microsoft Foundry, so the Bedrock connection is a supported setup too.